**What actually links a key in my customer's cloud account to their account with us? I see angle-bracket placeholders in the EFS template and don't know what goes there.**

Two IDs make the link for a customer-held key in Enterprise Frontier Safeguards (EFS) on Claude Platform. They appear near the top of `customer-key-setup.md`:

```markdown
- Organization ID: <ORGANIZATION_UUID>
- User profile ID: <USER_PROFILE_ID>
```

Filling them in is your job as the platform. Replace `<ORGANIZATION_UUID>` with the UUID of your organization that carries customers' traffic, without the `org_` prefix, and replace `<USER_PROFILE_ID>` with that customer's user profile ID. Replace every occurrence, because both placeholders show up again in the AWS KMS key policy block. Before the file goes out, also add where the customer should send the key details.